A scheduled task in Claude Cowork can run first-pass contract review automatically. To create one, ask Claude to set it up or open **Scheduled** in the sidebar. This prompt uses `/review`, the Commercial Legal plugin skill that checks an agreement against the team's playbook, once the team has customized it:

```
Set up a scheduled task for weekdays at 9am: check Contracts/Intake for new files and run /review on each one, writing the clause table and redlined draft to a subfolder named for the counterparty.
```